**Q: Per-user credentials in a Managed Agents session: which feature, and at what point do I supply them?**

The feature is vaults, and the point is session creation. Claude Managed Agents (beta, header `managed-agents-2026-04-01`) lets you authenticate with vaults, which means registering per-user credentials when you create sessions. If Dana and Luis each use your product and the agent needs different credentials for each of them, you register Dana's credentials as you create her session and Luis's as you create his.

Vaults serve a different need from two neighboring features. The session event stream is for sending events and steering a running session, and file mounting is for giving the agent files to process.